**Q: There's an "SME VERIFY" tag beside the initial theory in my `matter.md`. I take it that means the theory isn't settled and needs checking before we rely on it?**

That reading is correct. The `matter.md` template used by the `/matter-intake` skill in the litigation-legal plugin (anthropics/claude-for-legal) attaches this tag to the Initial theory paragraph, which covers our story, their story, the pivot fact and the initial posture:

```
[SME VERIFY — theory at intake is a working hypothesis; confirm with outside counsel before any filing or material communication that assumes this framing]
```

The tag names who should confirm the theory (outside counsel) and when: ahead of any filing or material communication built on that framing.